**Forum thread: "My stepper shows all the steps but nothing lights up"**

**Question.** I am building a step indicator for Claude Managed Agents (beta) in PHP. My agent has dynamic workflows turned on, so I get `workflow_run.*` events on the session stream. I draw the steps right away, but they sometimes stay grey for a long time. Is my handler broken? I also want a final "checked" badge based on the outcome evaluation.

**Answer.** Your handler may be fine. You are drawing from `workflow_run.created`, whose `phases` field lists the phases declared for the run, next to `name`, `description` and the run ID (`workflowRunID` in PHP). Being created is not the same as being started: `workflow_run.status_running` can lag behind. A run that begins idle might get `workflow_run.status_idle` first, and after an interrupt no status event might follow creation at all. Label that gap "waiting".

Light up a step on `workflow_run.phase_started` and close it on `workflow_run.phase_ended`. Each one carries `workflowRunID` and `workflowRunPhaseID`, the PHP names for `workflow_run_id` and `workflow_run_phase_id`. The ended event has one more field, `phase_started_id`, spelled `phaseStartedID` in PHP.

The badge depends on different events. An outcome is a goal defined for the agent, and its evaluation begins with `span.outcome_evaluation_start`, emits `span.outcome_evaluation_ongoing` as a heartbeat, and finishes each cycle with `span.outcome_evaluation_end`. Keep the badge pending on `needs_revision`, because a further cycle follows. Settle it on `satisfied`, `max_iterations_reached`, `failed` or `interrupted`, which are terminal, and give those four different labels.